**An `mcp_toolset` with default settings**

`mcp_toolset` is the `tools` entry that configures the tools of a Model Context Protocol (MCP) server on a Claude Managed Agents (beta) agent. In its shortest form it relies on two defaults:

```json
{ "type": "mcp_toolset", "mcp_server_name": "github" }
```

Every tool the server exposes is enabled, and the permission policy is `always_ask`, meaning the user approves each tool call before it runs. Set `permission_policy` to change that behavior. On Amazon Bedrock the default policy is a different one.